A freelance data analyst named Tomás spots charges on the API account of a former client. He is puzzled, because he signs into Claude Code with his own claude.ai subscription and assumed that his login decided who pays.

In Claude Code, an API key set as an environment variable determines the billing. While `ANTHROPIC_API_KEY` holds a key, usage is charged at API pay-as-you-go rates, and the bill goes to the API account that the key belongs to. Being logged in does not change this: the charge lands on the key's account even when the user is signed in with a claude.ai subscription or with a different Console account. Tomás still had the client's key in his environment, so that account paid for his sessions. Running `/status` in Claude Code shows which method is active, and unsetting `ANTHROPIC_API_KEY` lets him use his subscription's included usage.